**The Owner's role for plugin connectors on Team and Enterprise plans**

An Owner on a Claude Team or Enterprise plan adds a plugin's bundled MCP connector for the organization. A bundled connector is the remote MCP server that the plugin references in `.mcp.json`, which claude.ai and Cowork list under **Connectors** on the plugin's page. After the Owner has added it, members connect to it with their own account.